Before comparing anything, a developer at a recipe-app company wants a cleanup pass over logged security sign-offs. Some events carry a verb that his code has never seen, and a few name a device-management control that finds no partner in the live results.

The Security posture daily check, which uses the Compliance API on Claude Platform, has a rule for each case. A stored attestation activity whose `action` is not `attested`, `changed`, `renewed`, `cleared`, or `lapsed` is left out of the whole check, and each new `action` value is flagged for review once. An activity that names `mdm_cowork_required_organization` counts as one for `mdm_chat_required_organization`.

```python
KNOWN = {"attested", "changed", "renewed", "cleared", "lapsed"}
usable = [a for a in stored if a["action"] in KNOWN]
ALIAS = {"mdm_cowork_required_organization": "mdm_chat_required_organization"}
def control_of(a):
    return ALIAS.get(a["control"], a["control"])
```

This Python pass runs before activities are grouped by control.